When only one line of a long prompt breaks an organization's rule, the AI security server still has just two choices: let the request proceed as written or reject it. It can't strip out the line or reword it, since neither redaction nor rewriting is supported. That allow-or-deny design is a current limitation of Inference hooks, the Claude Enterprise feature that checks prompts before inference.